# Troubleshooting: permission and trust behavior that differs after Claude Code 2.1.336

Claude Code 2.1.336, dated December 3, 2026, changed several safety checks and prompts. The symptoms below match intended changes in that release.

**Symptom: on macOS, computer use refuses a click, or Claude can look at an app but not operate it.**
Cause: the release moved computer use on macOS to newer safety rules. Under them more clicks are refused, and certain apps are view only.

**Symptom: auto mode reviews a shell command that it let pass before.**
Cause: auto mode, which runs a safety check on actions, was changed to review more Bash and PowerShell commands.

**Symptom: you answered No at the `--add-dir` trust prompt during startup, and Claude Code kept running.**
Cause: No used to exit. From 2.1.336 it starts the session without that directory in most cases.
Fix: if you meant to quit, press Esc at the prompt, which still exits. If you stay in the session, remember that the declined directory is not part of it.

**Symptom: in VS Code, the "allow all edits" choice on a permission prompt now mentions deletes.**
Cause: the release changed the wording of that answer to say that it also allows deletes.
Fix: read the choice with deletes in mind, and pick a different answer if you do not want Claude removing files.

To confirm that these explanations apply to your machine, run `claude --version` and check that you have 2.1.336 or later.